During code review, a platform team lead sees a one-line change that points an existing CA certificate at a different tunnel. The author expects a quiet update. The lead knows otherwise.

In the Anthropic Terraform provider, the `tunnel_id` argument of `anthropic_beta_tunnel_certificate` is the ID of the tunnel, a string of the form `tnl_...`. It is required, and it cannot be updated in place. Changing it replaces the resource: Terraform destroys the certificate resource and re-creates it with the new value. The line in question usually looks like this:

```terraform
tunnel_id = anthropic_beta_tunnel.example_beta_tunnel.id
```

The lead asks the author to check what remains on the first tunnel afterwards, because a tunnel with no certificate refuses MCP traffic.